**Q: I'm adapting the Claude Cookbook's instant compaction example for a real app. It seems to have the model rewrite the full summary every time. Do I have to do it that way?**

You don't. The session memory is the running summary that replaces older messages at compaction time, and the Python demo class `InstantCompactingChatSession` regenerates all of it on every update. Its `_update_session_memory` method passes in the existing memory and asks `claude-sonnet-4-6` to "Return the entire session memory with updates to reflect new messages." Full regeneration is there for demonstration purposes. In practice, you may prefer to update the memory through a file edit. The demo makes a related simplification with storage: it holds the summary in the `session_memory` attribute, whereas a production version would write it to a `session_memory.md` file.